A team running a recipe app swapped its code-maintenance agent from Claude Sonnet 5.5 to Claude Opus 5.5 by changing only the model name. They assumed the comparison held everything else equal.

One thing did change: effort, the Claude Platform setting that trades cost for intelligence on each request. The default effort level differs by model:

| Model | Default effort |
| --- | --- |
| Claude Opus 5.5 | `medium` |
| Claude Sonnet 5.5 | `high` |
| Claude Fable 5.2 | `high` (on the Messages API) |

With effort left unset, their test compared Claude Sonnet 5.5 at `high` with Claude Opus 5.5 at `medium`. A later move to Claude Fable 5.2 on the Messages API would put them back at `high`. The team should record the effort level next to each model in its results and choose the level deliberately when it wants a particular pairing.